Scanned contracts keep arriving sideways at the property office where Gus works as a clerk. He notices that fixing them means producing the same bit of code every time, and he wants it saved once.

The skill-creator guide in the plugin-dev plugin (anthropics/claude-plugins-official) uses this case as its example of planning a script. A skill is a package that extends Claude's capabilities, and its `scripts/` folder holds executable code. For a `pdf-editor` skill handling queries like "Help me rotate this PDF," the guide's analysis has two parts. Rotating a PDF requires re-writing the same code each time, so a `scripts/rotate_pdf.py` script would be helpful to store in the skill.

The guide describes scripts as token efficient and deterministic, and says they may be executed without loading into context. It notes that Claude may still need to read them for patching or environment-specific adjustments.